The handler behind a job-search agent passes whatever address it receives straight to the browser. It failed on `example.com/careers` and treated the word "back" as a website.

For Claude's browser use tool (`browser_toolset_20260801`), the `navigate` member's `url` input is either an `http` or `https` address or one of three history keywords: `"back"`, `"forward"` or `"reload"`. The application's handler should work in this order:

1. Accept the history keywords.
2. Treat a URL with no scheme as `https://`.
3. Parse the URL with a URL parser, not a string prefix check, and answer any other scheme (`javascript:`, `file:`, `data:`, `chrome:`) with an error result.
4. Return a short acknowledgment, adding a `browser_state` block when the tab's URL or title changed.

The API doesn't filter the URLs that Claude opens, so it can't reject a bad one for the application.